**We bill teams internally in euros. Can the Claude Code Analytics API report cost in another currency, and where is the cost field anyway?**

The currency is fixed: `currency` is always `USD`, so any conversion to euros happens on your side. Cost appears once per Claude model, inside each entry of a record's `model_breakdown` array, as an `estimated_cost` object:

```json
"estimated_cost": {
  "currency": "USD",
  "amount": 113
}
```

Two details matter before you convert. First, `amount` is expressed in cents, so the object above means $1.13; divide by 100 to get dollars. Second, the figure is an estimate, as the field name says, so label it that way in your chargeback report. For a record's full estimated cost, add the amounts across all of its `model_breakdown` entries.